**Do Mythos models treat old thinking the way the small Haiku ones do? I haven't set any thinking clearing.**

That depends on which Haiku you mean. When a Claude API request omits the `clear_thinking_20251015` strategy, all Mythos models keep all prior thinking, and so do all Fable models. Claude Haiku 5.5 and later behave the same way. Claude Haiku 4.5 and earlier are different: they keep thinking only for the turn in progress.

A Mythos model thus matches Claude Haiku 5.5 and differs from Claude Haiku 4.5. To override any of these defaults, include `clear_thinking_20251015`, the context editing strategy for thinking blocks, which is in beta and enabled with the header `context-management-2025-06-27`.